**Sorry if this is basic, but can Claude Platform measure a message without me actually creating it? And will that figure match the real request to the token?**

Claude Platform can measure it, though the figure may not match exactly. The token counting endpoint, listed in the API reference as the `messages/count_tokens` method, takes your message and returns its total number of input tokens before the message is sent to Claude. Input tokens are the tokens in what you send.

That total is an estimate. In some cases, when you go on to create the message, the number of input tokens used differs from the count by a small amount. A pre-send count and the real request can therefore disagree slightly without anything being broken.